**Reference sheet: the 17 tools of the Getty Images MCP server**

The Getty Images MCP server is an integration that makes Getty Images content available in Claude conversations. Its Claude marketplace listing names 17 tools, which are sorted here into three groups of four, five, and eight.

**Search (four tools).** Every pairing of creative or editorial content with images or videos has its own tool, and all four names end in `_by_phrase`.

- `search_for_creative_images_by_phrase`
- `search_for_creative_videos_by_phrase`
- `search_for_editorial_images_by_phrase`
- `search_for_editorial_videos_by_phrase`

**Licensing-related (five tools).** Two of these begin with `license_`, one for each media type.

- `license_image`
- `license_video`
- `get_available_download_sizes`
- `get_rights_faq_answer`
- `list_my_products`

**Other tools (eight tools).** These complete the set.

- `asset_grid_by_ids`
- `build_brief`
- `confirm_curated_set`
- `get_comp_image`
- `get_comp_video`
- `get_images_details`
- `get_videos_details`
- `show_selection`

Many of the names come in image and video pairs, which makes the list easier to remember. Alongside `license_image` there is `license_video`, `get_comp_image` is matched by `get_comp_video`, and `get_images_details` has the counterpart `get_videos_details`. The search tools form two further pairs, one creative and one editorial. Spelling differs among the pairs: the licensing and comp names use the singular forms "image" and "video", while the details and search names use the plurals "images" and "videos". Seven tools have no such partner: `asset_grid_by_ids`, `build_brief`, `confirm_curated_set`, `get_available_download_sizes`, `get_rights_faq_answer`, `list_my_products`, and `show_selection`.